**On my ultrawide monitor, Claude Code's answers stretch across the whole terminal and they're tiring to read. Can I narrow the text without squashing code?**

Yes, use the `maxProseWidth` setting, which requires Claude Code v2.1.282 or later and can go in any settings file (user, project, local, or managed). It caps the width of the prose in Claude's responses so that lines stay readable in a wide terminal.

```json
{
  "maxProseWidth": 80
}
```

With this value, paragraphs, headings, lists, and blockquotes wrap within 80 columns. Your code won't be squeezed: tables and code blocks keep the full terminal width, whatever cap you choose for the prose.